**Where the hardening went in Anthropic's Kubernetes agent example**

Model-driven code runs in the agent pods, so those pods received the hardening effort in the claude-cookbooks example that hosts a Claude Agent SDK agent on Kubernetes. The services around them were left running as their stock images' default users, which means root. Before going to production, Anthropic's README for this tier says, a team should lock those services down to its own organization's baseline. The three unhardened services are the gateway, Redis and nginx.